Your team already has an Enterprise Admin API key and now wants Claude Academy enrollments, the records of members in Anthropic's courses on using Claude. Editing that key won't grant access. A fresh key is required, made in claude.ai by the organization's primary owner, and its reach stops at the organization where it was made. It exposes members' email addresses and course records to whoever has it, which is why it goes into a secrets manager. The scope to request on it is `read:academy`. The endpoint is open to Claude Enterprise organizations, except those with HIPAA readiness enabled.